"Do I type the case name first, or the action?" asks a paralegal learning the command that her firm uses to manage client files with Claude.

For `/litigation-legal:matter-workspace`, the command in Anthropic's `litigation-legal` plugin that manages per-client matter workspaces, the action comes first. The skill's argument hint gives the shape:

```
<new | list | switch | close | none> [slug]
```

The order matters because the skill tells Claude to dispatch on the first token of `$ARGUMENTS`, the text typed after the command name. That first word decides which of the five operations runs. The slug, a short lowercase name with hyphens that identifies a matter, follows it. The `new`, `switch` and `close` subcommands take a slug, while `list` and `none` are used alone. To move to a matter, she types:

```
/litigation-legal:matter-workspace switch zenith-renewal
```